The gap-surfacer skill is part of the regulatory-legal plugin (titled Regulatory Counsel Plugin) in Anthropic's claude-for-legal GitHub repository. It is a reference framework for tracking policy gaps and comment decisions, shared by two commands, `/regulatory-legal:gaps` and `/regulatory-legal:comments`. Users do not call it directly, since its frontmatter contains this setting:

```yaml
name: gap-surfacer
user-invocable: false
```

Instead, the gaps skill and the comments skill load gap-surfacer before they do any substantive work.